A freshly created Claude Enterprise invite, not yet accepted, comes back from the Admin API in this shape:

```json
{
  "type": "invite",
  "id": "invite_01QrStUvWxYzAbCdEfGhIj",
  "email": "newhire@example.com",
  "role": "managed",
  "invited_at": "2026-07-06T16:20:11Z",
  "expires_at": "2026-07-27T16:20:11Z",
  "accepted_at": null,
  "status": "pending",
  "rbac_group_ids": ["rbac_group_01UvWxYzAbCdEfGhIjKlMn"]
}
```

Note the `invite_` prefix on the ID and the null acceptance time. To produce such an invite from Python, pass the email address, the role and any group IDs to the SDK's create method:

```python
invite = client.organization.invites.create(
    email="newhire@example.com",
    role="managed",
    rbac_group_ids=["rbac_group_01UvWxYzAbCdEfGhIjKlMn"],
)
```